**Keeping the class name and the configuration in step**

Two configuration edits follow a change to the server class name in a Cloudflare Workers MCP (Model Context Protocol) project built from the scaffold in Anthropic's `build-mcp-server` skill. One is the migration entry `"new_sqlite_classes": ["MyMCP"]`, and the other is the Durable Object binding field `"class_name": "MyMCP"`. Both are in `wrangler.jsonc`, and each has to carry the new name. The declaration they must agree with is in `src/index.ts`, where it starts out as `export class MyMCP extends McpAgent`.